Perspective AI's connector in the Claude marketplace, used for AI-moderated customer interviews, includes a group of five automation tools and a group of three conversation tools in its tool list.

```
automation_create
automation_delete
automation_list
automation_test
automation_update
conversations_data_analysis
conversations_explorer
conversations_search
```

Names in the first group all begin with `automation_`, and names in the second group all begin with the plural `conversations_`.